# Dashboard spec: charting Compliance API headroom without mixing limits

**Goal.** Show how close our integration is to the shared limit of Claude Platform's Compliance API, which is 600 requests per minute per parent organization. Our Activity Feed pollers run on a schedule, and their combined rate over all keys, linked organizations and concurrent workers must stay below that limit. They slow down as `anthropic-ratelimit-requests-remaining` falls.

**Problem.** That header does not always refer to the shared limit, so one merged chart would mislead. Tag each sample with its endpoint and split the data.

| Panel | Samples from | What the headers describe |
| --- | --- | --- |
| A | Activity Feed calls | The shared limit |
| B | Remote session list with `order_by=updated_at` | The shared limit or the lower limit for that order |
| C | Security posture endpoint | The shared limit or the endpoint's own lower limit |

For panels B and C, the `anthropic-ratelimit-requests-*` headers report the limit that refused the request. When nothing refused it, they report the limit with fewer requests left. In both cases a request meets the lower limit only after the shared limit has let it through.

**Counting rule for panel C.** Security posture's own limit is keyed to the parent organization. A call that it refuses has nonetheless spent one request of the shared limit, so include those 429s in shared usage.

**Blind spot.** The remote session endpoints (sessions run in the cloud) have a second request budget per parent organization that these headers cannot chart. On its 429, any `anthropic-ratelimit-*` headers describe the shared limit, and `retry-after` is always `1`, a minimum wait rather than a reset time. Plot a plain count of such 429s, and have clients back off exponentially when they repeat.